**Failure handling** is the Inference hooks setting (Claude Enterprise) that governs every inspected request while the circuit breaker is tripped. The breaker trips after sustained webhook failures attributable to your AI security server, the endpoint that normally returns allow or deny verdicts. From then on Anthropic does not contact that server for any kind of check: prompts, tool calls or files (file checks are in beta). If **Block the request** is selected, users in the organization remain blocked until the breaker resets.